`RateLimitEvent` is a message that the Python Agent SDK emits when rate limit status changes, for example when it moves from `"allowed"` to `"allowed_warning"`. It has two practical uses. An application can warn its users before they hit a hard limit, and it can back off once the status is `"rejected"`. The status is read from the event's `rate_limit_info` field, as in this illustrative fragment:

```python
def on_rate_limit(event: RateLimitEvent) -> None:
    status = event.rate_limit_info.status
    if status == "allowed_warning":
        print("Approaching the rate limit")
    elif status == "rejected":
        print("Rate limit hit, backing off")
```